**Rank these for me by how much thinking they wreck: editing the system prompt, editing an old user message, adding a new message.**

Take a Claude API conversation on a model with preserved thinking, such as Claude Fable 5.2, with thinking blocks on turns 1, 2, and 3. The prefix check compares each block against the content before it.

1. Changing `system` or `tools` is worst. Both precede every block, so thinking 1, 2, and 3 all become invalid.
2. Changing turn 2's message is partial. Thinking 1 survives, while thinking 2 and 3 become invalid.
3. Adding the update as message 4 at the end costs nothing. All existing thinking stays valid.

In each of the three cases, the thinking Claude produces on turn 4 is valid.